Outbound calls from a Claude Managed Agents sandbox can be authenticated even though the sandbox holds only a placeholder, because the real secret is swapped in at egress. This works for a CLI, an SDK or a direct API call to a non-MCP service. The sandbox stays unaware of the value unless a service returns that secret in what it sends back. The vault credential that behaves this way is the `environment_variable` credential.